**The Spotify plugin for Claude only covers music, right? I mostly listen to spoken-word stuff.**

No, it covers more than music. The Claude marketplace listing for the Spotify plugin says that users can "Find podcasts and audiobooks that match your interests." Both kinds of spoken audio also appear in the opening line of the plugin's description, which presents it as a way to discover music, podcasts and audiobooks with personalized recommendations. Finding podcasts and audiobooks is listed as its own capability of Spotify in Claude, separate from asking for songs, artists, albums or playlists and playing them in Spotify.